**The DCF model Claude built is close, but I disagree with one assumption. Am I stuck with it?**

No. Output from a Claude for Financial Services Skill is something you review and refine. Once Claude has generated it, you can ask for adjustments or for additional analysis. For a discounted cash flow (DCF) model, tell Claude which assumption you would set differently and ask it to revise.

Changing the first pass is normal, because the Skill produces the draft and the judgment stays with you. The same applies to a comps table where you would swap out a peer, or to a number that doesn't tie out: point it out and request a revision. These Skills are in research preview, and access is limited to Claude for Financial Services users admitted from the waitlist.